The pairing of Claude Opus 5.5 at `high` effort with a Claude Fable 5.1 advisor scored 90.1% on Anthropic's internal agentic-coding benchmark. Opus 5.5, the executor running the loop, consulted about 1.4 times per attempt. The score was 1.7 points above the executor alone at the same effort, at the edge of run-to-run noise, and the cost was $2.92 USD per attempt, about 2.1 times as much. That point sits about on Opus 5.5's own effort curve, meaning the advisor bought roughly what extra effort buys.